**Q: I heard the healthcare company League got twice as fast at building product with Claude. Is that roughly right, and what was measured?**

Yes, for the measure that was reported. Anthropic's Claude Enterprise case study says League cut its product development cycle times in half. Cycle time here runs from idea through pull request, across League's product organization. The drop came in the four months after the Accelatron, a 48-hour company event League held in March in which teams tried to take real backlog problems to production. The figure is the case study's claim, and its endpoint is the pull request.